A Mac administrator at a design agency tried Claude Desktop on his own MacBook by dragging the app into place. Now he must reach sixty Macs whose owners have standard user accounts, and walking from desk to desk is out of the question.

Claude Desktop, including Claude Desktop on third-party (3P), has two macOS installers. The `.dmg` comes from claude.com/download, and the user drags **Claude.app** to Applications. The `.pkg`, called Claude PKG, is the one to deploy with MDM (mobile device management) to Macs with standard user accounts:

```
https://claude.ai/api/desktop/darwin/universal/pkg/latest/redirect
```

He uses the `.pkg` for the sixty Macs. To run tasks with all their tools on 3P, each Mac needs macOS 14 (Sonoma) or later, on Apple silicon or Intel (x64). If his MDM also carries the 3P configuration profile, that profile goes out before the app.